Before approving agent-driven releases, Nadia, an engineering director, wants two answers: where exactly does the agent have to stop, and how will she later tell its actions from an engineer's?

For Claude Code in CI/CD, the governing principle is that the agent may act up to the production gate and cannot pass it. Three controls enforce it:

- **Branch protection** makes whatever the agent writes a PR, leaving no direct path to main.
- **The production deploy hook** holds the release until a named release manager authorizes it.
- **Per-environment permission tiers** determine how much the agent may do on its way to the gate.

Her second question is answered by identity. Every non-interactive run acts under the agent's own identity, so the pipeline log keeps the agent's actions separate from those of the engineer who triggered the run.